**After I send `"result": "allow"`, what happens next, and when does the session pick up again?**

The tool runs. For a custom tool in Claude Managed Agents (beta), that step is yours: your application runs it and sends its result. The session continues once every blocking call is resolved, so approving one call out of two is not enough.

To clear them together, put several `user.tool_confirmation` events in one `events` request, as in this Python example:

```python
client.beta.sessions.events.send(
    "sesn_011CZkZAtmR3yMPDzynEDxu7",
    events=[
        {"type": "user.tool_confirmation", "tool_use_id": "sevt_011CZkZbMpR8aS3Wtv5Yq2Ln", "result": "allow"},
        {"type": "user.tool_confirmation", "tool_use_id": "sevt_011CZkZcNqT9bT4Xuw6Zr3Mo", "result": "allow"},
    ],
)
```

Sessions with async tools differ: the agent's other work can continue while a call waits.